Lena, a backend developer, starts a long coding session on her workstation and then leaves for the train. She'd like to keep directing that session from her phone instead of waiting until she's back at her desk.

The feature she wants is Claude Code remote control. In Claude Enterprise custom roles, this capability lets members control Claude Code sessions running on their own computer from claude.ai/code or Claude Mobile.

It has a dependency that is easy to miss, since the session runs on her own machine: it requires the Claude Code cloud sessions capability. Her administrator therefore needs to grant both Claude Code remote control and Claude Code cloud sessions through her custom roles. The features must also be enabled at the organization level, and Lena's role must be set to "Custom" for those roles to govern her access.